Sana's demo prints every object her agent emits, so the audience sees startup data and tool results mixed with what Claude says. She wants only Claude's replies on screen.

A Claude Agent SDK `query()` stream mixes system init, assistant, user, and result messages, so she filters for assistant messages. TypeScript checks the `type` field and reads the nested `message.message.content`:

```typescript
import { query } from "@anthropic-ai/claude-agent-sdk";

for await (const message of query({ prompt: "Explain this repo" })) {
  if (message.type === "assistant") {
    console.log(message.message.content);
  }
}
```

Python tests the class `AssistantMessage`, imported from `claude_agent_sdk`, and reads `message.content` one level higher:

```python
import asyncio
from claude_agent_sdk import query, AssistantMessage

async def main():
    async for message in query(prompt="Explain this repo"):
        if isinstance(message, AssistantMessage):
            print(message.content)

asyncio.run(main())
```

The difference in nesting is the detail to watch when moving code between the two languages.